**Q: I want a dashboard with KPIs and a custom Vega-Lite chart. I figured that's what rill-explore is for, right?**

No, that job belongs to `rill-canvas`. The Rill plugin in the Claude marketplace has a separate skill for each of the two dashboard types in the Rill business intelligence platform. The `rill-canvas` skill covers free-form canvas dashboards with charts, KPIs (key performance indicators) and custom Vega-Lite visualizations. The `rill-explore` skill covers interactive explore dashboards. A layout that combines KPIs with a custom Vega-Lite chart matches the canvas description. One of the plugin's suggested prompts shows how to ask for that type: "Build a canvas dashboard summarizing sales by region".